**License and copyright for `k12-check-for-understanding`?**

The skill is licensed under Apache-2.0, and its 2026 copyright is held by two parties, Anthropic, PBC and Learning Commons. The license field in the skill's frontmatter, in the GitHub repository anthropics/k12-teacher-skills, reads:

```yaml
license: "Copyright 2026 Anthropic, PBC · Copyright 2026 Learning Commons · SPDX-License-Identifier: Apache-2.0. Complete terms in LICENSE and NOTICE."
```

That line is a summary. The complete terms for `k12-check-for-understanding`, which builds short formative math checks with a teacher guide, are in the LICENSE and NOTICE files.